The team behind a recipe-planning app gets two requests in one week. Engineering wants to know how many Claude calls and tokens the app consumed, and the bookkeeper wants to know how many dollars it cost.

The beta Usage and Cost Analytics API on Claude Platform answers each question with its own endpoint, and it has exactly these two:

```text
GET /v1/organizations/analytics/usage
GET /v1/organizations/analytics/cost
```

The `usage` endpoint reports token counts and request counts, so it serves the engineers. The `cost` endpoint reports cost in USD, so it serves the bookkeeper directly. Rows from the first endpoint carry their metrics in a `usage` object, and rows from the second carry them in a `cost` object. Requests to either one send the `anthropic-beta: analytics-usage-cost-2026-08-24` header along with an `anthropic-version` header.